# Version and shell differences that affect `ant` scripts

A team that shares scripts for the Anthropic CLI, `ant`, across laptops and CI machines meets three environment-dependent behaviors.

| Condition | Behavior |
|---|---|
| `ant` 2.14.1 or later, with `jq` | Required for the stream-before-send session loop |
| `ant` 2.17.0 or later | A failed request's error message goes to stderr |
| `ant` before 2.17.0 | The error message goes to stdout |
| PowerShell | An unquoted `@completion` is read as a variable and dropped |

**The 2.14.1 floor.** Stream-before-send is the shell pattern for watching a Managed Agents session (the `beta:sessions` commands). The script holds the event stream on a file descriptor with `exec {stream}< <(ant beta:sessions:events stream ...)`, lets it connect, sends the kickoff message, reads events and frees the descriptor with `exec {stream}<&-`.

**The 2.17.0 boundary.** Failures can be shaped the way successes are. Where `--transform` extracts fields from a successful response, `--transform-error` extracts them from an error:

```sh
ant beta:agents retrieve --agent-id bogus --transform-error error.message -r
```

This reduces the error to its message. The method, URL and status go to stderr on both sides of the boundary, and only the message changed streams. A script that captures the command with `$(...)` therefore receives the message on an older version and does not receive it from 2.17.0 onward unless it redirects stderr.

**The quoting rule.** Shell completion is generated for `zsh`, `bash`, `fish` or `pwsh`:

```sh
ant '@completion' pwsh
```

The quotes around `@completion` stay in place, because PowerShell otherwise removes the argument before `ant` sees it.